Work still running inside the database can get in the way of a Kubernetes upgrade of self-hosted Claude Managed Agents. The new release has to migrate the database before it starts the server, and a query or a transaction that has been running for a long time can block that migration. Rule out both kinds before running `helm upgrade` on the server chart, `kubernetes/server/chart`. The place to see them in your database is `pg_stat_activity`.